**Q: I figured Azure-hosted Foundry just lags on the newest release, so dropping back from Claude Fable 5.2 to Claude Fable 5 should get system messages working mid-conversation. True?**

Dropping back won't help, because Microsoft Foundry (hosted on Azure) lists no Fable model for mid-conversation system messages, the `role: "system"` entries that you append to `messages` in the Messages API. Claude Fable 5.2, Claude Fable 5.1 and Claude Fable 5 all accept them on Microsoft Foundry (hosted on Anthropic), Claude Models on Google Cloud (Google managed), Claude Platform on AWS, and Amazon Bedrock (bedrock-runtime), the last through InvokeModel only and not Converse. If you're staying on Azure hosting, choose a model supported there, such as Claude Opus 5.5, or use the top-level `system` field instead.